**Where an added credential comes from**

When a Claude Code session's request leaves your network carrying a credential that the session didn't attach, it may have been added along the way. The value could have been read through a YAML secrets file on the proxy's machine, derived from the AWS or Google Cloud identity of the machine or pod, or supplied from what your organization saved in its settings. Those are the three sources from which the self-hosted Agent Proxy adds credentials to requests.